**`web_fetch.permission_policy` in `anthropic_beta_agents`**

`permission_policy` is the `web_fetch` tool's permission policy for tool execution, as returned by the `anthropic_beta_agents` data source of the Anthropic Terraform provider (`anthropics/anthropic`, in public beta). Its full schema path is:

```
items.tools.agent_toolset_20260401.configs.web_fetch.permission_policy
```

The block contains three attributes, all read-only: `always_allow`, `always_ask` and `auto`. The schema lists no nested fields under any of the three.